**Custom prompts don't get dynamic-section exclusion**

An agent built on the Claude Agent SDK with its own custom system prompt gains nothing from the preset's cache-sharing switch, because the SDK disregards that switch whenever a custom prompt replaces the `claude_code` preset. The setting takes effect only inside the preset object, as in the Python form below. Its name is `exclude_dynamic_sections` in Python (`claude-agent-sdk` v0.1.58 or later) and `excludeDynamicSections` in TypeScript (`@anthropic-ai/claude-agent-sdk` v0.2.98 or later).

```python
system_prompt={"type": "preset", "preset": "claude_code", "exclude_dynamic_sections": True}
```